**Testing that a stored count reappears after `/clear`**

*My Claude Code mod stores a count and shows it on a pane's second tab. How do I prove it returns after `/clear`?*

Stub the store to hold 7, fire the event that follows `/clear`, then look for the number:

```typescript
test('the saved count comes back after /clear', async ($, on) => {
  on('store.get', () => ({ value: 7 }))
  on('classic.SessionStart', () => ({}))
  await $.classic.SessionStart({ source: 'clear' })

  // PANE: the pane's mount arguments
  const ui = await $.ui.mount({ ...PANE, surface: 'terminal' })
  await ui.press({ key: 'tab-two' })
  expect(await ui.find({ type: 'Text', text: 'Count: 7' })).toBeDefined()
})
```

Passing requires your `classic.SessionStart` hook to copy the stored value into `$.state` before the pane draws. If the mod lacks that hook, the pane shows `Count: 0`, `find` yields `undefined`, and `toBeDefined` fails.